Kofi unpacked a bundle for a slide presentation and found only an index file, with no folder of content beside it. The request had succeeded, so his unpacking tool at the training company crashed looking for a directory that wasn't there.

This is valid behavior for the Compliance API's Artifact version download, `GET /v1/compliance/apps/code/artifacts/{artifact_id}/versions/{version_id}` with `multi_file_format=zip`. A ZIP archive can leave out some of the version's files, even all of them, and the response is still a `200`. An archive that holds no file has no `files/` folder.

The index, `files.json`, explains what happened. Its `files` field lists what the archive holds, and `omitted_files` lists the version's files that were left out. Kofi's tool should read both fields first and not assume `files/` exists. Content that an Artifact keeps outside the version's files appears in neither field.